**`WebFetch` tool input in a Claude Code PreToolUse hook**

`WebFetch` fetches and processes web content. Its `tool_input`, as delivered to a Claude Code PreToolUse hook (a handler that runs before a tool call), contains `url`, the address to fetch from, and `prompt`, the prompt to run on the fetched content. An optional number, `offset`, counts the characters to skip from the start of the page. Claude sets `offset` to keep reading a long page, and the field requires Claude Code v2.1.290 or later.

```json
{
  "hook_event_name": "PreToolUse",
  "tool_name": "WebFetch",
  "tool_input": {
    "url": "https://example.com/api",
    "prompt": "Extract the API endpoints"
  },
  ...
}
```